**I inherited a project and found the string `skills-2025-10-02` in it. The previous developer is gone. Is there a path forward, or do I rebuild from nothing?**

There is a path forward. Claude Platform provides migration steps for moving from `skills-2025-10-02`, so start with those before you consider a rewrite. The API in question is the Skills API, which is served at this path:

```
/v1/skills
```

To size the job, search the project for both strings, `skills-2025-10-02` and `/v1/skills`. Then compare each place you find against the migration steps and the current usage of the Skills API.